**Should GitHub IDs be bare or quoted in an Anthropic federation rule?**

Quoted. A workload identity federation rule in the Claude Admin API takes its claim values as strings, and the two GitHub identifiers are no exception, so an ID written without quotes has the wrong type. The rule applies to both `repository_id` and `repository_owner_id` inside `match`. To find the two values for a given repository, substitute the owner and repository name in `gh api repos/OWNER/REPO --jq '.id, .owner.id'`.

```python
repo_id = "<repo-id>"    # .id, kept as a string
owner_id = "<owner-id>"  # .owner.id, kept as a string
match = {"audience": "https://api.anthropic.com",
         "claims": {"repository_id": repo_id, "repository_owner_id": owner_id,
                    "ref": "refs/heads/main", "event_name": "push"}}
```